A network engineer at a logistics company is asked which ports to open so that developers can reach Claude models through one internal service. She wants the shortest list possible.

That service is Claude apps gateway, a private HTTPS endpoint that developers sign in to before their Claude Code sessions reach Amazon Bedrock. Anthropic's worked AWS example, which targets customer-managed infrastructure and is not a supported production deployment, chains three security groups and allows only three inbound paths:

- `claude-gateway-alb`, on the load balancer, accepts TCP 443 from the corporate network CIDR.
- `claude-gateway-svc`, on the gateway, accepts TCP 8080 from the load balancer.
- `claude-gateway-db`, on Postgres, accepts TCP 5432 from the gateway.

Each tier hears only from the one before it, so her list has three entries: 443, 8080 and 5432. If the team picks EKS instead of ECS Fargate, the first two groups go unused.